A sailing club's race-results tool runs on a machine in the clubhouse, served at `https://results.club.example:8443`, and that name points to an address on the club's private network. The volunteer who maintains it wants Anthropic to call this machine when an agent session changes state.

Webhooks in Claude Managed Agents, a beta feature on the Claude API and Claude Platform on AWS, do that job, but this address breaks two rules. An endpoint URL must use HTTPS on port 443, and its hostname must be publicly resolvable.

The private address has an immediate consequence. When Anthropic connects and the URL resolves to a non-public IP address, the endpoint is disabled on the spot, and its `disabled_reason` field reads `auto-disabled: endpoint URL resolved to an invalid address`. The volunteer needs to serve the receiver on port 443 under a name that resolves to a public IP.